**Q: Formulas never click for me until I see real numbers. Can someone walk through rank fusion when two searches disagree on the order?**

Claude Academy's "Claude with Amazon Bedrock" course has a worked Reciprocal Rank Fusion (RRF) example. `VectorIndex` (semantic search) ranks Section 2, Section 7, Section 6. `BM25Index` (keyword search) ranks Section 6, Section 2, Section 7. Each chunk scores 1/(k + rank) per index, summed, with the constant k set to 1:

```
Section 2: 1.0/(1+1) + 1.0/(1+2) = 0.833
Section 7: 1.0/(1+2) + 1.0/(1+3) = 0.583
Section 6: 1.0/(1+3) + 1.0/(1+1) = 0.75
```

Higher scores mean more relevant chunks, so the merged order is Section 2 first, Section 6 second and Section 7 third.